The use of frontier models in security that Anthropic considers probably the highest-impact is also the one it calls least glamorous. It consists of keeping notes as an incident unfolds, putting timestamps on artifacts when they are gathered, following lines of investigation the responder has not yet reached, and turning the transcript into a draft postmortem after the incident closes. In "Preparing your security program for AI-accelerated offense," Anthropic names this role incident scribe and parallel investigator.